During code review on a fantasy-football advice bot, a comment reads: "Our endpoint hostname has `us-east-2` in it, so the model runs in that region." The reviewer isn't sure that follows.

It doesn't. On Claude Platform on AWS, each workspace is bound to one AWS region, and that binding controls two things: which gateway endpoint the client calls, and where AWS-side resources (IAM, CloudTrail, billing) are scoped. It does not pin where model inference runs.

Pinning inference takes a separate setting. The team either sets `inference_geo` on each request or configures a workspace default with `default_inference_geo`. Setting `inference_geo="us"` keeps inference within US data centers at a 1.1x pricing multiplier. With neither set, requests use `global` and can route to any Anthropic-operated data center worldwide. The `inference_geo` parameter works on Claude 4.6 and later models; earlier models return a 400 error.